**I'm not an admin. Can I still find out which models Auto has been choosing for my chats?**

Yes, provided your organization has Member analytics on. Open Settings > Usage, where you can see how many of your chats used Auto over the last 30 days and what it picked for them.

Auto is the model router in the unified Claude experience, in beta for Enterprise plan organizations, and it chooses among Haiku 5.5, Sonnet 5.5, and Opus 5.5. If Settings > Usage shows nothing about Auto, Member analytics being off is the thing to ask your admin about, because this view depends on it.